Renee runs workplace technology for an architecture firm. She wants an internal dashboard that shows the account-wide Zoom setting for the firm's Cisco and Polycom meeting rooms, with a button that lets her change it.

The dashboard makes two calls, and each has its own granular OAuth scope, the permission string that Zoom attaches to an endpoint. The Zoom plugin in Anthropic's knowledge-work-plugins repository lists them in its granular scopes reference, in the Account group of Conference Room Connector (CRC):

```
Get Cisco/Polycom Room Account Setting
  crc:read:rooms_account_settings:admin
  crc:read:rooms_account_settings:master

Update Cisco/Polycom Room Account Setting
  crc:update:rooms_account_settings:admin
  crc:update:rooms_account_settings:master
```

Displaying the setting uses the `read` scope, and the change button uses the `update` scope. Both share the resource name `rooms_account_settings`, and both come in an `:admin` and a `:master` form.